A platform engineer arrives on Monday to find that the code scans started on Friday never finished. Nobody in the team chat admits to stopping them, and she wonders whether scanning was switched off entirely.

The Compliance API's activity feed, `GET /v1/compliance/activities`, keeps this history for Claude Code Security. Four values of the `activity_types[]` filter cover it:

- `claude_code_security_center_config_updated`: Security Center scanning was enabled or disabled for an organization.
- `claude_code_security_scan_created`: a scan was started.
- `claude_code_security_scan_cancelled`: a project's in-flight scans were cancelled.
- `claude_code_security_scan_run_updated`: one scan run was archived, unarchived or resumed after a billing pause.

To tell a cancellation from an organization-wide switch, she requests both types:

```http
GET /v1/compliance/activities?activity_types[]=claude_code_security_scan_cancelled&activity_types[]=claude_code_security_center_config_updated
```

A page can hold fewer than `limit` activities while `has_more` is `true`, so she keeps paging until it is `false`.